**Questions and answers on the contents of the CallMeMCP Phone plugin**

*What does the plugin include?*
The Claude marketplace listing for CallMeMCP Phone shows two included items whose names differ only in capitalization: Callmemcp and callmemcp.

*How do the two items differ?*
Callmemcp, with a capital C, is described as connecting to callmemcp.com. The lower-case callmemcp is the item that calls or texts through CallMeMCP, and it uses the callmemcp MCP tools to do so.

*Whose phone does callmemcp contact?*
Its description says that it calls or texts the user's own phone.

*When does it call or text?*
The described condition is that the user asks for it. The examples in the listing are "call me", "text me when it's done" and "ring me if you get stuck". The first is a plain request for a call, while the other two tie the contact to an event, either the work finishing or the agent getting stuck.

*Who makes the plugin?*
CallMeMCP Phone is made by Serdar Oztetik.

*What does the Verified label on the listing mean?*
Verified is the plugin's developer tier. The Claude marketplace explains that Verified plugins come from developers whose identity Anthropic has verified, and CallMeMCP Phone is listed in that tier.